Support agents at a software company use a help-center editor, where Claude writes full troubleshooting articles into a `draft_article` tool. They often have a customer waiting, and the product lead asks whether the draft could start appearing sooner.

The Claude API offers two ways to stream tool input. Standard buffered streaming holds each parameter value until it is complete and validated. Fine-grained tool streaming skips that step, which shortens the time to the first fragment of a large parameter such as a document or a block of code. A latency-sensitive editor with article-length input fits the second mode.

The team sets `eager_input_streaming` to `true` on `draft_article` and keeps streaming enabled on the request. The cost is that the API performs no JSON validation on that input, so the editor must be built to handle partial or invalid JSON.